**From a failed batch line to an error kind in Rust**

A useful failure report for a batch run through Claude's Message Batches API lists each failed request's `custom_id` next to the kind of error it met. While reading result lines with the Anthropic Rust SDK, the failures show up in the `MessageBatchResult::Errored(result)` arm. The expression that yields the kind there is `anthropic::ErrorEvent::from(&result.error).kind()`.

```rust
let id = line.custom_id;
if let MessageBatchResult::Errored(result) = line.result {
    eprintln!("[{id}] {:?}", anthropic::ErrorEvent::from(&result.error).kind());
}
```